Rafael routes each case about flagged messages to the team that owns the workspace involved. One morning his Python script crashes on a case that names no workspace.

The script reads from List Review Cases (`GET /v1/compliance/review/cases`), a beta endpoint of the Claude API. Each case object has `type: "compliance_review_case"` and a unique `id` of the form `rvc_...`. Its `organization_id` is the UUID of the organization that sent the flagged messages, which the case belongs to. Its `workspace_id` (`wrkspc_...`) identifies the workspace that sent them, and this field can be null. It is null when the messages have no workspace, and it can be null for the default workspace.

Rafael falls back to the organization when the workspace is missing. Here `case` is one item of the response's `data` array:

```python
route_key = case["workspace_id"] or case["organization_id"]
print(case["id"], route_key)
```